Every Monday, Daniel briefs the owner of an electronics shop on how the listings are doing. The owner asks the same things each time: how many people saw and clicked the products, whether the prices are out of line with the market, and which products and brands are selling best.

Daniel can find those answers through `google-merchant-center-reports`, a skill in the Google Merchant Center by Markifact plugin from the Claude marketplace. The skill reports on Google Merchant Center performance through Markifact. It covers product clicks and impressions (an impression is a time a product was shown), price benchmarks and price suggestions, and best-selling products and brands. Each of the owner's three questions lines up with one of those groups, and the price suggestions give Daniel something to bring when the benchmarks show a gap.